Copying and pasting eats Samira's afternoons. A research analyst working in VS Code, she pastes notebook tracebacks, failing test output and file names into the Claude Code chat by hand.

Claude Code 2.1.331 (November 23, 2026) added four VS Code entry points that replace much of that:

- **Add Cell to Chat**, in the notebook cell menu, attaches a cell with its outputs or error.
- **Fix with Claude Code** appears as a quick fix for errors and warnings, and on failed tests in the test peek and the Test Results view. It puts the problem into the chat box.
- **Add to Chat** is in the right-click menu of changed files in the Source Control view.
- **Resolve Merge Conflicts** is in the editor title of a file with merge conflicts and on the Merge Changes group in Source Control.

For a broken cell, Samira picks Add Cell to Chat.